An engineer for a travel-expense app has just connected the Claude API to her monitoring tool. Her plan for checking it is to fire real prompts at the app and refresh the dashboard until something shows up.

The Claude Console offers a direct check. An OpenTelemetry destination, the configuration that tells the Claude API where to send spans, has its own page, which opens after saving. Verification takes two steps:

1. Click **Send test** on the destination's page. A message reports either that the destination received the test span or how the delivery failed.
2. Look in the observability platform for a span named `anthropic.test`.

The first step gives her the delivery result as the Console reports it. The second confirms in her own tool that the span arrived.